**I had half-finished Cowork tasks on my Mac from September 2026, plus a few scheduled ones. What happened to them in the cloud switch?**

The two kinds were handled differently. On Pro, Max, and Ultra plans, Claude Cowork tasks started on your computer before October 6, 2026 stayed on that computer. You could keep working on them until they were done, and each one showed a banner saying it runs only on this computer.

Scheduled tasks did not stay local. The ones you had created on your computer moved automatically to the cloud, where the work runs on Anthropic's servers. New scheduled tasks run in the cloud as well.